**How the Claude Agent SDK reports that no valid structured output is left**

When an agent has made several attempts and still holds no JSON that satisfies your schema, the Claude Agent SDK signals it on the result message. This covers runs where the output kept failing validation, and also runs where a model fallback retracted a finished output and no retry successfully replaced it. For both, the result's `subtype` is `error_max_structured_output_retries`. Test for that exact string in TypeScript or Python to give this failure its own handling branch, separate from other errors.